**We mirror each memory in our own database. When a store gets deleted, which per-memory webhook should trigger removal of the mirrored rows?**

No such webhook exists. With Claude Managed Agents webhooks (beta), deleting a memory store cascades to its memories and memory versions, and none of them emits an event of its own. The single `memory_store.deleted` event is the signal, so let it trigger cleanup of everything you mirrored from that store.

Skip the follow-up `GET` for this event type. Webhook events carry a type and an ID, and handlers normally fetch the resource to see its state. After a deletion there is no object left to fetch, so treat `memory_store.deleted` itself as final. The event also fires when the deleted store had already been archived.